Carrying encrypted traffic in and deciding where it goes are handled by software from two vendors, though you host both pieces in your own network. Transport is the job of Cloudflare's open-source connector, cloudflared, which only ever connects outbound to the tunnel edge. Ending the inner TLS session, validating upstream IPs against an allowed range, and routing to a Model Context Protocol server are the job of Anthropic's proxy. In MCP tunnels on Claude Platform, a research preview, this pair is called the tunnel stack.